**The fix needs two edits**

Gareth, a systems administrator at an insurance broker on Claude Enterprise, corrected the email attribute that OneLogin sends at login and assumed he was finished. Staff still can't reach their seats.

He changed only the SAML attributes used for single sign-on (SSO). The SCIM parameters, which control the email used to provision seats, stayed as they were, because the two mappings must be updated independently. The fix for a OneLogin SSO/SCIM email mismatch, on Enterprise plans and Console organizations using SCIM provisioning, points both at OneLogin's **Email** field:

1. In Applications → [Claude app] → Parameters, find the row for the email attribute Claude receives and change the Value to Email.
2. In the SSO tab (or Parameters for SAML attributes), set the email attribute to the same Email field.
3. Click "Save."

Gareth must then trigger a full re-sync, since an incremental sync will not update existing records.